Several subagents in one Claude Managed Agents (beta) session can be blocked at the same moment, one waiting for approval of a tool call and another waiting for a custom tool's result. Your client can see all of these requests in one place, because the server cross-posts them from each subagent's own session thread to the session-level event stream, called the primary thread. To learn which thread raised a given request, read the event's `session_thread_id` field.